Advisor >= executor, or the response is HTTP 400: this constraint governs every Claude API request that pairs a main model with a second model declared on a tool. "Executor" means the model set at the top level of the request, and "advisor" means the one named inside the tool. The feature that imposes the check is the advisor tool, which is in beta. After a change to either model, the pair has to satisfy the comparison again.